`params._meta` is where the Claude API places W3C trace context in requests to an MCP server, such as `tools/call`. The `traceparent` value there lets your server put its own OpenTelemetry spans under the API's spans. For a `tools/call` request specifically, the `traceparent` references the MCP client span.